According to the NIH/FDA clinical trial protocol template in the clinical-trial-protocol skill (Anthropic's anthropics/healthcare repository), every adverse event has its relationship to the study intervention or to study participation assessed, with a level of specificity appropriate to the study design. The protocol is to describe the method used to determine that relationship. The template observes that some protocols may use a binary assessment, related or not related, while others may have a scale of relatedness.